Every morning, someone at a marketing-copy startup opens an S3 bucket by hand to see whether Anthropic has sent anything to investigate. A developer proposes automating this through the bucket's own notification settings.

Anthropic doesn't recommend that for the Case bucket of Enterprise Frontier Safeguards (beta). The setup file asks you not to edit the bucket's configuration after deployment, except to set `ReviewExpiryDays`. On Amazon S3, two approaches leave the bucket unchanged while catching new Safety Cases (investigation requests) and Safety Notices (messages from Anthropic):

- **Scheduled listing.** A recurring job lists `review-cases/` and `review-notices/` with `ListObjectsV2`, compares each list with the previous run's, and alerts on each new object.
- **AWS CloudTrail.** Turn on data events for those two prefixes, then match `PutObject` and `CompleteMultipartUpload` in an Amazon EventBridge rule.